Sofia writes grant applications on a small laptop and wants as much room as possible for her conversation with Claude. The panel along the side of the window takes up space, and she has searched every page of Settings for a switch that removes it for good. For now she has been dragging the window partly off the screen.

That panel is the sidebar, and in the Claude app it is not currently possible to disable it completely, which is why her search turned up nothing. What she can do is close it. The button at the top left of the sidebar opens or closes it, so she can click the button when she starts drafting and click it again when she needs the sidebar back.